**Q: I'm new to this and was looking at adding MT Newswires to Claude. How many tools come with it, and what are they called exactly?**

Seven. The MT Newswires listing in the Claude marketplace, which presents the company's MCP server for real-time financial news, names these tools:

- `fetch_news_by_security`
- `fetch_news_batch`
- `search_news`
- `search_news_by_metacode`
- `list_metacodes`
- `format_news`
- `onboarding`

The names are easier to remember in groups. Two begin with `fetch_news`, and two begin with `search_news`. The remaining three are `list_metacodes`, `format_news` and `onboarding`. The word "metacode" appears in two names: in the singular in `search_news_by_metacode` and in the plural in `list_metacodes`.